If you work through the Agent SDK and want ultracode, the Claude Code mode where Claude plans workflows for substantive tasks unprompted, a settings file is not the only place to supply the key. The Boolean `ultracode` can also be passed in the Agent SDK's `apply_flag_settings` control request. Workflow planning still needs a model with `xhigh` effort support and dynamic workflows enabled for you.